**Q: What's the recovery picture after the hourly sandbox cutoff in self-hosted Claude Managed Agents: how long is the gap, and what's left?**

A: On Kubernetes and Docker Compose, a sandbox stops after about 1 hour and the turn continues in a new one. The new sandbox usually starts within about 2 minutes on Docker Compose and about 6 minutes on Kubernetes.

Files in `/workspace`, the agent's working directory, are kept, and that includes any files the interrupted tool call left there. Files in `/tmp` are lost. Background commands are not restarted, so a file watcher that the agent launched earlier won't be running in the new sandbox. Unsaved changes to memory stores are lost too.